A very long scope string can cause an unexplained failure when you add a Claude Tag Bundle credential: status `400`, with no error code to identify the cause. The Claude Tag API, in beta and limited to Claude Enterprise organizations, allows at most 4,096 bytes in `scope`. The same per-field maximum, with the same response when exceeded, applies to `subject`, `audience`, `issuer` and `token_endpoint`.